Claude Opus 4.8 can filter its own code-review findings in a single pass, and the prompt should then be concrete about the reporting threshold, the line between what gets reported and what gets omitted. Qualitative terms such as "important" are best avoided. An example of concrete wording:

```text
report any bugs that could cause incorrect behavior, a test failure, or a misleading result; only omit nits like pure style or naming preferences.
```

This text names three consequences that qualify a bug for the report and limits omissions to nits.